A background thread in a Linux Zoom Video SDK app may need the SDK to act, yet SDK methods must run on the GLib main thread. The Zoom plugin for Claude solves this by handing the work over. The thread allocates a context struct holding the SDK pointer and data, and passes it with a callback, `executeOnMainThread`, which makes the SDK calls, deletes the context and returns `G_SOURCE_REMOVE`.

```cpp
auto* ctx = new CallContext{sdk_, someData};
g_idle_add(executeOnMainThread, ctx);
```

The handoff is safe across threads because `g_idle_add()` is thread-safe and queues the callback on the GLib main loop.